**The Claude Code Discord plugin keeps asking for long numeric IDs for people and channels. Where do I even find those in Discord?**

Those numbers are snowflakes, Discord's numeric IDs, and Developer Mode lets you copy them. Turn it on under **User Settings → Advanced → Developer Mode**. After that, right-click any user and choose **Copy User ID**, or right-click a channel and choose **Copy Channel ID**. For your own ID, right-click your avatar in the lower-left.

A user ID goes into a command such as `/discord:access allow 184695080709324800`, which adds that person to the allowlist. A channel ID goes into `/discord:access group add 846209781206941736`, which enables the bot in that channel.